`StreamEvents`, the Go SDK call that opens the event stream of a Claude Managed Agents session, delivers only events that occur after the stream opens. For that reason it goes before `client.Beta.Sessions.Events.Send` when a program submits a user message. Both methods live under `client.Beta.Sessions.Events`.

```go
stream := client.Beta.Sessions.Events.StreamEvents(ctx, session.ID, anthropic.BetaSessionEventStreamParams{})
defer stream.Close()

if _, err := client.Beta.Sessions.Events.Send(ctx, session.ID, anthropic.BetaSessionEventSendParams{
    Events: []anthropic.BetaManagedAgentsEventParamsUnion{{
        OfUserMessage: &anthropic.BetaManagedAgentsUserMessageEventParams{
            Content: []anthropic.BetaManagedAgentsUserMessageEventParamsContentUnion{{
                OfText: &anthropic.BetaManagedAgentsTextBlockParam{
                    Text: "Summarize the repo README",
                },
            }},
        },
    }},
}); err != nil {
    panic(err)
}
```